# Worked Example: A 4-Minute Test Run with Claude Async Tools (Python SDK)

A coding agent has a custom `run_tests` tool that needs 4 minutes. Async tools, on a model that supports them, let the application reply immediately and report later. In this example with `claude-opus-5-6`, the conversation takes three requests.

Request 1 carries the user's task, and Claude calls `run_tests`. Request 2 follows right away with a result marked `status: "running"`. Claude says that the tests are running and calls `wait`, the tool for waiting on a result. The application leaves that call unanswered until the tests finish. Request 3 then sends the whole history:

```python
client = anthropic.Anthropic()

response = client.messages.create(
    model="claude-opus-5-6",
    max_tokens=1024,
    tools=[
        {
            "name": "run_tests",
            "description": "Run the test suite of one package. A run takes minutes.",
            "input_schema": {
                "type": "object",
                "properties": {"package": {"type": "string"}},
                "required": ["package"],
            },
        },
        {"type": "wait_20261101", "name": "wait"},
    ],
    messages=[
        {"role": "user",
         "content": "Run the tests of the api package and tell me what failed."},
        {"role": "assistant", "content": [
            {"type": "tool_use", "id": "toolu_01", "name": "run_tests",
             "input": {"package": "api"}},
        ]},
        {"role": "user", "content": [
            {"type": "tool_result", "tool_use_id": "toolu_01",
             "content": "Started job 12. The tests are still running.",
             "status": "running"},
        ]},
        {"role": "assistant", "content": [
            {"type": "text", "text": "The tests are running."},
            {"type": "tool_use", "id": "toolu_02", "name": "wait", "input": {}},
        ]},
        {"role": "user", "content": [
            {"type": "tool_result", "tool_use_id": "toolu_02",
             "content": "A result arrived."},
            {"type": "tool_result", "tool_use_id": "toolu_01",
             "content": "227 passed, 1 failed: test_login"},
        ]},
    ],
)
```

Both tools appear in `tools`. The wait entry uses only its fixed `type` and `name`, because `max_wait_seconds` and `cache_control` are optional. The `wait` call has an empty `input`. In the last message, `toolu_02` answers the wait, and `toolu_01` is reused for the outcome. That final block needs no `status`, since a block with neither `status` nor `is_error` equals `completed`. Claude's response reports which test failed.